**Recipe: tidying up an organization after a project ends**

A finished project leaves members, API keys and a workspace behind. This recipe cleans up with the Admin API's Python SDK, where everything sits under `client.beta.organization`. The default client reads an Admin API key from `ANTHROPIC_API_KEY`.

**Take stock of the members.** One loop covers everyone. Setting `limit=10` asks for pages of ten, and the iterator keeps fetching until none remain.

```python
for user in client.beta.organization.users.list(limit=10):
    print(f"{user.id}: {user.email} ({user.role})")
```

**Adjust who stays.** Use the printed `id` values to change a role or remove a member. If someone new is taking over, send an invite by email address.

```python
client.beta.organization.users.update("user_...", role="developer")
client.beta.organization.users.remove("user_...")
client.beta.organization.invites.create(email="user@example.com", role="developer")
```

**Switch off the project's key.** `api_keys.update` can make two changes. Passing `status="inactive"` deactivates the key, and `name` gives it a new name.

```python
client.beta.organization.api_keys.update(
    "apikey_...", status="inactive", name="New Key Name"
)
```

**Look at the rate limits for the next project.** Reports exist at two levels. The organization's takes no ID, while a workspace's takes the workspace ID. You may narrow a report with the optional `model` or `group_type` filter.

```python
client.beta.organization.rate_limits.list(model="claude-opus-5-6")
client.beta.organization.workspaces.rate_limits.list("wrkspc_...")
```

These two lists support pagination as well, so don't assume a single response holds everything.